**Q: Snake case or camel case for the array keys on the PHP tool runner? And how do I spot a cut-off response?**

Camel case. The PHP SDK's tool runner (beta) for the Claude API uses keys that match the named parameters of `toolRunner()`, so the token limit is `maxTokens` for both reading and writing. To detect truncation, compare `$message->stopReason` with the enum's `value`.

```php
use Anthropic\Beta\Messages\BetaStopReason;

foreach ($runner as $message) {
    if ($message->stopReason === BetaStopReason::MAX_TOKENS->value) {
        $current = $runner->getParams()['maxTokens'];
        if ($current >= 8192) {
            break;
        }
        $doubled = min($current * 2, 8192);
        $runner->setMessagesParams(['maxTokens' => $doubled]);
    }
}
```

Calling `setMessagesParams()` in the loop skips the automatic append, so the truncated message is discarded and the next iteration retries.